**Q: Am I right that Auto Labels in Superhuman Mail is the feature that tells apart the emails I have to answer from the ones that are just for my information?**

Yes. The listing for the Superhuman Mail plugin in the Claude marketplace says of Auto Labels: "Separates what needs a reply from what is FYI." A message that is waiting on your answer is therefore kept distinct from one that you only need to read.

Auto Labels is one of three features that the listing names for staying on top of email. The other two are Auto Drafts, which drafts replies in your own voice, and Auto Archive, which moves low-priority emails out of the inbox without deleting them.